**How do I check that a Managed Agents webhook is authentic in a Go HTTP handler? I'd prefer not to write signature code.**

One call in the Go SDK covers both verification and parsing. Give `client.Beta.Webhooks.Unwrap` the raw request body and the request headers:

```go
event, err := client.Beta.Webhooks.Unwrap(rawBody, r.Header)
```

Here `rawBody` is the raw body of the incoming request and `r.Header` holds its headers. `Unwrap` verifies the signature using `ANTHROPIC_WEBHOOK_SIGNING_KEY`, so set that key for the service that receives the webhooks. It also returns the parsed Claude Managed Agents event, which saves a separate decoding step. After handling `err`, switch on `event.Data.Type` to route each kind of event to the logic you want.